# Design note: what happens to local files in a Claude Cowork project

A classic project in Claude Cowork can be built on a folder that already exists on a computer. With "Use an existing folder", that folder serves as the project's context, and the user names the project, chooses where on the computer to save it, adds instructions, attaches any further files, and clicks "Create". Two later events change how such a project appears, and both leave the files alone.

**The move to the Claude account.** Claude Desktop automatically moves folder-based projects into the user's Claude account. Pro, Max, and Ultra users get this in Claude Desktop, while Team and Enterprise users get it once Chat and Cowork unified (the combined chat and Cowork experience) is on for them. The project's name stays the same, and the original local project is no longer shown in the projects list.

The descriptive parts go to the account: name, description, and instructions, with any Google Drive links, plus a copy of the project's memory if memory is on for the account. For a project linked to a project in Claude, the description and instructions land in that linked project instead.

The folders and files remain on the computer, with nothing uploaded and nothing deleted. Earlier sessions on that computer remain as well, listed under the project in Claude Desktop.

**Archiving.** When a Cowork project is archived, its metadata disappears from the UI but is not removed locally. Any related files or folders stored on the computer are unaffected.